Three pieces of a Zoom Video SDK app need a home in a Next.js App Router project: the credentials, the code that signs the session token (a JWT) on the server, and the component that shows the call. The Zoom plugin for Claude, built by a partner and stored in Anthropic's knowledge-work-plugins repository, assigns them as follows. The key and secret belong in `.env.local`:

```
ZOOM_SDK_KEY="your-key"
ZOOM_SDK_SECRET="your-secret"
```

The call interface is the file `app/video/page.tsx`, and the token is produced by the API route `app/api/signature/route.ts`.